Non-lawyers reading a legal summary from Claude should not run into jargon that confuses them, and any reader should find the text clear and simple to follow. The success criterion covering this is readability. A summary should also portray legal arguments and positions fairly and without slant, which evaluators assess under the criterion named bias and fairness.